**nest_asyncio in the Claude SubQuestionQueryEngine notebook**

`nest_asyncio.apply()` permits nested event loops, which are normally not allowed. The Claude Cookbook's SubQuestionQueryEngine recipe (March 1, 2024), a Python notebook running LlamaIndex with Claude Opus 5.5, calls it for convenience and marks it as necessary only in a Jupyter notebook. Jupyter already runs an event loop behind the scenes, so starting another one for async queries nests the two.

```python
import nest_asyncio
nest_asyncio.apply()
```